**Telling whether the Anthropic SDK sent a request more than once**

A trace can show how often the Anthropic SDK had to send a request again, whether for a retry or any other reason. The count is stored as an `int` on the SDK's OpenTelemetry span for that request. A request that was never resent has no such attribute rather than a zero, so filtering on its presence finds the resent requests. The attribute to check is `http.request.resend_count`.